**When to use a tool and what to pass to it**

Claude has two questions to settle about any tool offered to it on Amazon Bedrock: when the tool should be used, and which arguments the underlying function takes. Each question is answered by a different part of what the developer writes. Guidance on when to use the tool comes from the name and description, placed at the top. Detail about the function's arguments comes from the schema placed beneath them. Together these two parts make up the tool definition.